A newer gateway release is out, and Ingrid, the on-call release engineer, needs it running on her company's Claude Gateway. The service was deployed with the Terraform module for Cloud Run in the anthropics/claude-code repository, and she asks whether running the apply again is enough.

It is not. The module does not build the container image, and a bare re-apply under an unchanged tag does not roll a new revision. Ingrid reruns the docker build and push under a new tag, with the new release binary downloaded and `VERSION` set to it:

```bash
docker build --platform=linux/amd64 --provenance=false \
  -f ../Dockerfile -t "us-east5-docker.pkg.dev/<project>/claude-gateway/gateway:${VERSION}" ..
docker push "us-east5-docker.pkg.dev/<project>/claude-gateway/gateway:${VERSION}"
```

She then bumps `image_tag` in `terraform.tfvars` to the new tag and runs `terraform apply`.